A newly hired systems administrator, Tomasz, finds a connection to a company code server that nobody remembers setting up. He wants to know who added it, what they named it and which machine it points at.

Anthropic's Compliance API logged that moment as a `ghe_configuration_created` activity, a `GheConfigurationCreated` object meaning that an admin created a GitHub Enterprise (GHE) configuration. He requests it like this:

```
GET /v1/compliance/activities?activity_types[]=ghe_configuration_created
```

The entry's `actor` identifies who created it, and `ghe_configuration_id` identifies the configuration. Three more fields describe it: `display_name` is the name given to the configuration, `hostname` is the hostname of the GitHub Enterprise instance, and `port` is a custom port, if not the HTTPS default. All three are optional and can be null, so Tomasz shouldn't expect every entry to fill them.